**Q: We've onboarded plenty of wallets into Tres Finance, and our spreadsheets don't always spell network names the way Tres does. What does the wallet upload skill do with a network it doesn't recognise?**

It proposes a match and checks it with you. In the TRES Finance plugin for Claude Code, the tres-wallets-upload skill tells Claude to take an unknown network name and fuzzy-match it to the nearest value of `ParentPlatform`, the TRES enum of platform names. Claude is then instructed to show a warning banner and ask you to confirm the match. The approximate match is therefore a suggestion, and the decision to accept it is yours.